A finance analyst at a design agency asks the platform engineer every month for one thing: what each person's Claude use cost. The engineer writes Go and wants to pull the figures per user rather than assemble them by hand.

The Anthropic Go SDK (anthropic-sdk-go) has a beta organization analytics method for the user cost report, `client.Beta.Organization.Analytics.UserCostReport.List`. It takes a context and a query of type `anthropic.BetaOrganizationAnalyticsUserCostReportListParams`, and it sends GET /v1/organizations/analytics/user_cost_report.

```go
// client: the SDK client; ctx: a context.Context
// query: anthropic.BetaOrganizationAnalyticsUserCostReportListParams
page, err := client.Beta.Organization.Analytics.UserCostReport.List(ctx, query)
if err != nil {
	return err
}
```

The result is a `*pagination.ReportPageCursor[anthropic.BetaAnalyticsCostUsersItem]` together with an `error`. The page type here is `ReportPageCursor`, so a helper written for `PageCursor` values does not match it.